**Briefing for IT admins: Design and Slides in Claude Desktop on third-party (3P)**

Anthropic's Claude changelog announced that Design and Slides are now generally available in Claude Desktop on third-party, which is abbreviated 3P. The two features are for making designs and slide decks with Claude. The changelog entry is filed under the Design feature, the Desktop surface, and the IT and admins department.

*What users get.* A person working in Claude Desktop on 3P can ask Claude to produce a slide deck or a design, with a wireframe being one example of a design. The result comes back in an artifact, and the user can edit it right there in the artifact.

*What admins do.* An admin turns the features on for the organization's users from the Enterprise Admin Console. The path is Organization settings > Desktop 3P > Capabilities. On that page the admin turns on Artifacts first and then turns on Design, Slides, or both.

*What to decide.* The admin's choice is among three options: Design alone, Slides alone, or the two together. An organization whose users need wireframes and other designs would turn on Design, one whose users need decks would turn on Slides, and one that needs both kinds of output would turn on both. In each case the Artifacts setting is switched on before the others.